Before committing to a career path, it helps to know how AI is already being used in that line of work. Do people in the role treat AI as a thinking partner (augmentation), or do they hand routine tasks over to it entirely (automation)? Answers for hundreds of occupations are available in the job explorer of the Anthropic Economic Index, where anyone can investigate the specific roles they are targeting.